**We archive notes by moving them to an `/archive/` path. My report counts `"created"` versions as new files, so won't those moves inflate the count?**

They won't. In a Claude Managed Agents memory store (public beta), a move is a rename made with `memories.update`, and the memory version (history snapshot) that it records has `operation` set to `"modified"`, even when only `path` changes. In Python:

```python
client.beta.memory_stores.memories.update(
    mem.id,
    memory_store_id=store.id,
    path="/archive/release_checklist.md",
)
```

The value `"created"` comes from `memories.create` at a new path. Watch your `"modified"` count, though, since that value also covers `content` changes and the agent's own writes to the mounted store. Renaming onto an occupied path returns `409 memory_path_conflict_error`.